**Seeing that a vulnerability finding was permanently deleted**

Permanent deletion of a Claude Code Security vulnerability finding is logged in the Compliance API. The entry gives the numeric ID that the product displays for the finding, in the number field `vulnerability_id`, and the tagged ID of the scan that contained it, in `scan_id`. Among the results of `GET /v1/compliance/activities`, these deletions have the activity type `claude_code_security_vulnerability_deleted`.